# Briefing: cloud recording start and stop events in Zoom WebSockets

**Where they are documented.** The file `partner-built/zoom-plugin/skills/websockets/references/events.md` belongs to the partner-built Zoom plugin in Anthropic's knowledge-work-plugins GitHub repository. It documents the events available via Zoom WebSockets, and its sample JSON payloads cover the meeting events along with the two recording events described here.

**The start event.** Zoom triggers `recording.started` when cloud recording starts. In the plugin's sample, `payload.object` (the event-specific data) holds six fields: `id`, `uuid`, `host_id`, `topic`, `start_time` and `recording_start`. The two times differ by a minute in the example, with `start_time` at `2024-01-25T10:00:00Z` and `recording_start` at `2024-01-25T10:01:00Z`.

**The stop event.** The trigger for `recording.stopped` is cloud recording coming to a stop, and the reference applies that to both a pause and an end. Its sample is shorter, with four fields in the object:

```json
{
  "event": "recording.stopped",
  "payload": {
    "account_id": "abcD3ojkdbjfg",
    "object": {
      "id": 1234567890,
      "uuid": "abcdefgh-1234-5678-abcd-1234567890ab",
      "recording_start": "2024-01-25T10:01:00Z",
      "recording_end": "2024-01-25T11:00:00Z"
    }
  }
}
```

**How the samples relate.** Both carry `id`, `uuid` and `recording_start`. The fields `host_id`, `topic` and `start_time` appear in the `recording.started` sample and not in the `recording.stopped` one, whereas `recording_end` appears only in the latter. None of the four fields in the stop sample says whether the recording was paused or ended.